Claude's per-model minimum cacheable prefix lengths, the token counts a prefix must reach before prompt caching stores it, hold on every platform where the model is available. Amazon Bedrock comes with an extra pointer: Bedrock users are directed to AWS's prompt caching documentation for per-model minimums, for failure behavior, and for the names of the usage fields.